Autumn is approaching, and a knitter wants the same seasonal search words on all her scarves and hats on Etsy. She has also realised that none of those listings say the items are made of wool.

She can use `bulk-edit-tags`, one of the skills in the Bulk Edit Listings for Etsy plugin in the Claude marketplace. It does three things to many Etsy listings at once: it adds tags, it clears all their tags, or it sets materials. The skill is intended for a seller who wants the same tag or material on several listings, or who wants seasonal tags. For the knitter, that covers the autumn tags and wool as the material. The edit comes with a preview and approval.